**Q: I'd like Claude Code to update from the stable releases, and I don't want old session transcripts sitting on my laptop for more than about three weeks. Which settings cover that?**

You want `autoUpdatesChannel` and `cleanupPeriodDays` in `settings.json`:

```json
{
  "autoUpdatesChannel": "stable",
  "cleanupPeriodDays": 20
}
```

Setting `autoUpdatesChannel` to `stable` makes Claude Code take its updates from the stable channel. Setting `cleanupPeriodDays` to `20` deletes session transcripts older than 20 days. Note that the cleanup reaches further than transcripts: other local session data older than that age is deleted too. The value 20 is only an example rather than a recommendation, so choose the number of days that suits you. In `~/.claude/settings.json`, both keys apply to every project you open.